A session in the Claude Managed Agents beta cannot start from nothing: it needs a stored configuration to reference. That object is the agent, created once through `agents.create()` before any `sessions.create()` call. Suppose you later want a revised system prompt or an extra tool. Making a second agent would forgo version history, so rollback and side-by-side comparison of versions would not be available. The correct move is to update the existing agent through `POST /v1/agents/{id}`, which bumps its version and leaves the ID in use.